**Why smart report drilldowns show "User" instead of names**

By default, anyone drilling into sessions in a Claude Enterprise smart report sees "User" where a member's name would be, and session IDs are hidden. Whether viewers can ever learn who ran a session depends on one optional organization setting, found under Analytics in Organization settings > Capabilities. That setting is the "Allow attribution to individual users" toggle, and it remains off unless an Owner or Primary Owner turns it on.